**Q: Weird one: since we hooked our authorization server up to Claude Tag's federated agent access, the log shows a new grant for every single request Claude makes. Why isn't it reusing the access token?**

Look at `expires_in` in your token response. When it is under 5 minutes, over 1 day, or missing, Claude exchanges a fresh token on every request, which shows in your log as one grant per request. Return a lifetime that is neither under 5 minutes nor over 1 day.

The response must be a JSON body containing `access_token` and `expires_in`. The `token_type` field can be left out, but if it is present, its value must be `Bearer`.